**Claude Tag spend lands in the "Other" slice after a migration**

A Claude Enterprise dashboard maps product values to display labels and sends anything unknown to "Other". After moving from the legacy reports to the beta Usage and Cost Analytics API, Claude Tag usage falls into that slice. The mapping still has the hyphenated key from the legacy value `product: "claude-tag"`. Requests are not the cause, since the `products[]` filter accepts either spelling. The fix is on the reading side, where the value to match is now `product: "claude_tag"`.